# Design note: a table for Compliance API remote sessions

This note describes how to store entries from the `data` array of `GET /v1/compliance/apps/sessions/remote`, the list of Cowork sessions that run in Anthropic-managed cloud environments.

**Identity and ownership.** Each row keeps `id`, `organization_uuid` and `created_at`, which is RFC 3339 in UTC. `claude_project_id` is nullable, since a session need not be bound to a project. `agent_id` is nullable too: it names the owning automated agent and is null for user-owned sessions. At most one of `user` and `agent_id` is set, so a rule demanding exactly one would be stricter than the API.

**Origin.** `product_surface` records the Claude product that the session was created from, and it fits a free-text column better than a closed enum. Its current values are:

- `cowork_remote`: Cowork sessions started on claude.ai web or mobile
- `claude_tag`: Claude Tag sessions started in Slack
- `claude_in_slack_legacy`: sessions of the earlier Claude in Slack app
- `claude_projects`: sessions of a project whose `is_coordinated` is true

More values will arrive as other surfaces launch, so an unknown one is filed as an unclassified surface, not rejected. Null occurs for sessions older than the field, for surfaces that do not stamp it and for unrecognized tag values.

**Scheduling.** `scheduled_task_id`, prefixed `trig_`, points to the scheduled task whose run started the session. That task may be gone, so the column should not require a matching task record. Null means only that no task is recorded; one may still have started or run in the session.

`scheduled_task_trigger` (`scheduled`, `github_event`, `api` or `on_demand`, with more values possible) is always null on the list endpoint, so this call cannot fill it. It is set only on sessions returned as the user's chat, and it is null when not known.